When a Claude API request names its workspace, the value has to be a valid workspace ID, such as `wrkspc_01AbCdEfGhJkLmNpQrStUvWx`. If the `anthropic-workspace-id` header holds anything that isn't one, the request is rejected because of the header value itself. The response has status 400 and error type `invalid_request_error`, and you can identify this case by its message: `anthropic-workspace-id header must be a valid workspace ID.`